Plugins and skills are part of the setup that Claude Desktop brings to an SSH session, where Claude Code runs on a remote machine. Desktop copies most of your enabled user-scope plugins to that machine, along with most of the plugins and skills of your Claude account. Any plugins that Desktop omitted are listed in the session. The plugin and skill files are copied as they are, so keep secrets out of them unless you trust the remote machine with those secrets.